While refereeing a manuscript, a peer reviewer notices a cited title that fits the authors' argument suspiciously well. The DOI beside it leads to a real paper, yet she doubts that the title and the identifier belong together.

Scholar Sidekick, an MCP plugin in the Claude marketplace, offers `verifyCitation` for this case. The tool cross-checks the cited title against the resolved record at the cited identifier. Its purpose is to detect the AI-driven fabrication pattern documented by Topaz et al. (Lancet 2026). According to the plugin's listing, the dominant pattern is a real DOI paired with an invented title, which simple identifier resolution cannot catch. Comparing the title in the manuscript with the record behind the DOI is what exposes such a mismatch. `verifyCitation` is a single-citation check, so each doubtful reference is verified separately.